**Q: Our organization connected a Slack workspace to Claude Tag. Is there an API call for changing that workspace's settings?**

Yes. The Claude API has a beta endpoint for this, Update Slack Workspace:

```
POST /v1/organizations/claude_tag/slack_workspaces/{id}
```

It changes the Claude Tag settings that a single Slack workspace stores. You put the workspace's identifier, which starts with `slws_`, in the path, and you send the changes in a `settings` object in the JSON body, for example `{"settings": {"enabled": true}}`. The method is POST, although the update is partial: settings you leave out keep their current values. A successful call returns a `BetaClaudeTagSlackWorkspace` object that describes the workspace.